`report/frontend/atoms.jsx` contains `ArtifactView`, the place to change when a flow needs artifact handling that the prebuilt viewer of the `/claude-api hillclimb` eval report lacks. After editing it, running `frontend/scripts/build.sh` rebuilds the viewer used to review the Claude app's cases. One caveat applies: these frontend sources are not extracted with the claude-api skill.